**A migration checklist item: what is last in `messages`?**

Before upgrading a Claude Messages API integration, look at the final entry of each request's `messages` array. If it's an `assistant` message that your code wrote, known as a prefill, delete it and finish on the `user` turn. Next, ask what that text achieved. Schema-following JSON moves to structured outputs, while other formats and preamble removal move to the system prompt. The step is required when leaving Claude Opus 4.5 or Claude Sonnet 4.5, because their recommended replacements take no prefill.